**Auto mode prompts or denies calls when telemetry is off**

A Claude Code user who runs auto mode with telemetry or feature flags turned off, or behind an LLM gateway in that state, may see calls get a prompt or a denial because the server can't check them. This came from version 2.1.319, released November 6, 2026, which removed the fallback to the built-in classifier for such calls. The change did not touch Bedrock, Vertex or Foundry. Anyone who wants the built-in classifier to stay in use sets the environment variable `CLAUDE_CODE_AUTO_MODE_SERVER=0`.